The owner of a secondhand furniture marketplace must approve one of two versions of a Claude feature that detects duplicate listings. Her developer has been sending a blended score and choosing the weights himself, which means he has been deciding whether a missed duplicate is worse than a wrongly removed listing.

That decision belongs to the owner, and the eval report can hand it to her. Giving each confusion-matrix metric its own column makes the tradeoff visible. With made-up results:

| Version | Accuracy | Precision | Recall | Specificity | False-positive rate |
|---|---|---|---|---|---|
| A | 0.88 | 0.71 | 0.88 | 0.88 | 0.12 |
| B | 0.88 | 0.88 | 0.60 | 0.97 | 0.03 |

Precision is the share of flagged listings that are duplicates, recall the share of duplicates flagged, and specificity the share of unique listings left alone. Version A catches more duplicates, while B bothers fewer honest sellers. She can pick the side that matters to her business.